# Worked example: a Zoom Cobrowse session with a custom PIN

This example follows one Zoom Cobrowse SDK session from creation to end, using the calls shown in the Cobrowse SDK features reference of the partner-built Zoom plugin for Claude.

The developer in this example already has a PIN system and wants to use it in place of Zoom-generated PINs. The feature for this is Bring Your Own PIN, abbreviated BYOP. It is set when the `ZoomCobrowse` instance is created, and the placeholder `'YOUR_CUSTOM_PIN'` is replaced with the real custom PIN:

```javascript
const cobrowse = new ZoomCobrowse({
  sdkKey: SDK_KEY,
  token: token,
  byop: {
    enabled: true,
    pin: 'YOUR_CUSTOM_PIN'
  }
});
```

Next come the event handlers, each registered with `cobrowse.on(eventName, callback)`. The `sessionStarted` callback receives a session object with a `pin` property. The `agentJoined` callback receives an agent object with a `name` property. No argument appears in the `sessionEnded` handler.

```javascript
cobrowse.on('sessionStarted', (session) => {
  console.log('Session started:', session.pin);
});

cobrowse.on('agentJoined', (agent) => {
  console.log('Agent joined:', agent.name);
});

cobrowse.on('sessionEnded', () => {
  console.log('Session ended');
});
```

Suppose the session has to stop for a moment and then carry on. The instance has one method to pause it and another to resume it:

```javascript
cobrowse.pause();
cobrowse.resume();
```

When the work is finished, a third method on the same instance ends the session:

```javascript
cobrowse.endSession();
```